A quality manager reviewing an investigation finds the sentence "drift was checked" and no figures beside it. He cannot tell whether anyone calculated anything. The root-cause-capa skill in Anthropic's Claude for Manufacturing plugin says a response like that has not shown its work. For its SPC (statistical process control) check, it requires five rows in the figures block every time:

1. Centreline
2. UCL, the upper control limit
3. LCL, the lower control limit
4. The basis: individuals or X-bar, n points, which runs
5. The run rule, with its result

The rows are printed even when nothing drifted, because the numbers are the evidence that the check ran. The skill's example of such evidence reads: "UCL 0.00207, no point beyond, no run rule fired".